Suppose `claude-opus-5-5` refuses a request sent with `cache_control={"type": "ephemeral"}`. The application wants the first retry that works, and an exception only when none is left. It lists (messages, token) pairs in order: continuation with the credit token, original with the token, then original without it if no server tools ran. This Python SDK loop tries them on `claude-opus-4-8`, stepping down on 400 errors, and is the recovery pattern for the fallback credit beta.

```python
client = anthropic.Anthropic()

def recover(attempts):
    for index, (retry_messages, retry_token) in enumerate(attempts, start=1):
        try:
            return client.beta.messages.create(
                model="claude-opus-4-8",
                max_tokens=1024,
                cache_control={"type": "ephemeral"},
                messages=retry_messages,
                fallback_credit_token=retry_token or anthropic.omit,
                betas=["fallback-credit-2026-07-01"],
            )
        except anthropic.BadRequestError:
            if index == len(attempts):
                raise
```